Unneeded tabs take up browser resources, and closing them releases those resources. That is one of two things to try when Claude performs poorly while working in the browser through the Claude in Chrome extension. The other is to consider splitting a complicated task into a series of smaller steps. One measure lightens the browser's load, while the other changes how the request is structured.